**`transformations` on an image block (Claude Messages API)**

`transformations` is an optional object on an image content block in the Claude Messages API. It configures what the server does to that image before the model observes it. Each key names a condition under which the server transforms images, and the key's value picks the transformation. Any key you leave out keeps its default behavior, so sending `{}` is equivalent to not sending the field.

```json
{
  "type": "image",
  "source": {"type": "url", "url": "https://example.com/photo.jpg"},
  "transformations": {"oversized_image": "downsize"}
}
```